`previous_message_id` on a message thread's continue request (beta, Messages API) takes the `id` of the latest response, so hand-written code updates its saved value after each successful turn. Recording happens only once the call has succeeded: the new messages go into the history, then the assistant reply, then the `id` is stored.

```python
history.extend(new_messages)  # record the turn only once it succeeded
history.append({"role": "assistant", "content": reply.content})
previous_id = reply.id
```